Keeping up with regulatory feeds can be done in two ways with the regulatory-legal plugin in Claude for Legal, Anthropic's repository of legal agents and skills. A scheduled sweep with a materiality filter is the job of the reg-change-monitor agent. An immediate check, requested by the user and returning a report of what is new, comes from the command `/regulatory-legal:reg-feed-watcher`, which runs the reg-feed-watcher skill.